**Q: We have long-lived chats that already called an MCP server whose name Claude Opus 5.6 refuses. If we switch those chats to the new model midway, what has to be renamed?**

Three things need the new name. As with a fresh conversation on the MCP connector, change it in `mcp_servers` and in `tools`. A running conversation adds a third location: every `mcp_tool_use` block that you send back as history has a `server_name` field, and each of those must be renamed too. The field is `serverName` in Java and PHP, and `ServerName` in C# and Go.

Changing those blocks has a side effect. It is an edit to earlier turns of the conversation, so on Claude Opus 5.6 you might have to drop the blocks that fail as a result.